Before each customer call, account manager Femi opens his calendar, his CRM and his inbox in separate tabs and skims them in a hurry. He would prefer to hear a briefing while he makes coffee.

On paid plans, Claude's voice mode, a spoken conversation with Claude, can pull from connected apps in the middle of the conversation. These include email, calendar, docs and Slack. Femi can say "catch me up on today's email," or ask Claude to brief him for the call from his calendar and CRM, without leaving the conversation. Afterward he can talk through how the call went and have Claude draft the notes.

Voice mode can also search the web. That ability is older: voice mode could already search before it gained access to connected apps.